`APIConnectionTimeoutError` is a subclass of `APIConnectionError` in the Anthropic TypeScript SDK. It does not appear at the first slow attempt under default settings. An attempt that exceeds `timeout`, the per-attempt limit in milliseconds, causes the SDK to retry the request, twice by default. The error is thrown if the last attempt times out as well.

```typescript
const client = new Anthropic({
  timeout: 60 * 1000 // applies to each attempt; two retries by default
});
```